**What JSON is the evaluating model supposed to send back for a `type: "prompt"` hook in Claude Code, and which keys are mandatory?**

A prompt hook has an LLM evaluate your prompt, and that model must respond with JSON in this shape:

```json
{
  "ok": true | false,
  "reason": "Explanation for the decision",
  "impossible": true | false
}
```

`ok` carries the decision. `reason` explains it and is required whenever `ok` is `false`. `impossible` is optional: the model returns it alongside `ok: false` when it judges that the condition can never be satisfied. Only `Stop` and `SubagentStop` act on `impossible`; agent hooks and other events ignore it. The effect of `ok: false` differs by event, while `ok: true` leaves the action to be handled as if the hook weren't there.